**Formio MCP**

Formio MCP is the MCP (Model Context Protocol) server that comes with the Form.io plugin for Claude. In the plugin's "What's included" list on the Claude marketplace, it carries the label "Runs on your computer," so it executes on the user's own machine. It ships alongside the plugin's skill library, which covers the Form.io API and form JSON schema guidance.